**Q: My MCP server runs locally on the same machine as the client. Pagination only matters for remote stuff, right?**

That's only half right. Pagination in the Model Context Protocol (MCP), meaning that a server returns list results in smaller chunks instead of in one response, is especially important when connecting to external services over the internet. It is also useful for local integrations, because it helps avoid performance issues with large data sets. If your local server has a large number of resources, resource templates, prompts or tools to list, paginating those list operations is still worthwhile even though nothing crosses the internet.